Grace administers Claude for a publishing house. A record of an environment change shows an empty list of products, and she fears that nothing can start sessions there anymore.

The empty list means the opposite. In the Claude Compliance API, an `environment_updated` activity from `GET /v1/compliance/activities` can include a `products` entry in `updates`. Its optional `current_products` names the products that may start new sessions in the environment after the change, and it is empty when every product may. A restricted environment looks like this:

```json
{"type": "products", "current_products": ["claude_tag"]}
```

Two limits apply. The earlier list is not recorded, so Grace cannot see what was allowed before. The entry is also not proof of success: it means the products were set, or may have been set in a case where the outcome of a failed change is not known.